A landlord who rents out three small flats does most of her paperwork in conversations with Claude, and her tenants answer their phones far more reliably than their email. She wants to send out a lease renewal, get it signed electronically, and see where it stands without leaving the chat.

RIA Sign covers this case. It is a plugin listed in the Claude marketplace for electronic document signing via WhatsApp. Once she adds it to Claude from its listing, she can send documents for electronic signature and track them from Claude. The tenants receive the signature request on WhatsApp. The landlord signs in to the plugin through OAuth with her own RIA Sign account, and she should keep in mind that sending a document dispatches real WhatsApp messages to the people she names as signers.